**What counts as a valid issuer value in an MCP authorization response**

An `https` URL with neither a query component nor a fragment component, identical to the issuer identifier published through metadata discovery: that is the only acceptable form for the issuer value in a Model Context Protocol (MCP) authorization response. The URL rule comes from RFC 8414 Section 2. Both conditions are mandatory (MUST) for the `iss` parameter under SEP-2468, the Final MCP proposal from 2026-03-25.